Checking how a task goes with a different model and the agent's instructions removed takes one Python call in the Claude Managed Agents beta. The request names `claude-sonnet-5-6` as the model and passes `None` to clear the system prompt for this session only:

```python
session = client.beta.sessions.create(
    agent={
        "type": "agent_with_overrides",
        "id": agent.id,
        "model": {"id": "claude-sonnet-5-6"},
        "system": None,
    },
    environment_id=environment.id,
)
```

Afterward, `session.agent.model.id` and `session.agent.system` hold the values that took effect. The stored agent is untouched, since the changes are passed through the `agent_with_overrides` form of `agent`.